**Still on 0.15.0 with Compose: which service do I bounce after reloading PgBouncer?**

*Just changed `pool_mode` to `session` for self-hosted Claude Managed Agents, using a reload.*

After a reload, or when a provider manages PgBouncer, restart the servers right after the change. On 0.15.0 or earlier the Compose service is `cma-onprem`, so run this in the running stack's directory:

```bash
docker compose restart cma-onprem
```

Later releases use `docker compose restart cma-server`. The Kubernetes equivalent is:

```bash
kubectl -n cma-server rollout restart deployment -l anthropic.com/role=server
```

If you operate PgBouncer yourself, there's another way to reconnect the servers: stop PgBouncer with its `SHUTDOWN` command and start it again rather than reloading.